**Q: OK, I want to try opening Asana or Figma inside Claude. Where do I actually go to turn this on?**

Go to claude.ai/directory and connect to the apps under the "featured" section. Those are the getting-started steps that Anthropic gave on January 26, 2026, when it announced interactive connectors, also called MCP Apps. An interactive connector is a work tool that shows up right in the Claude conversation, where you can open it and interact with it. The tools Anthropic listed as usable directly in Claude on that date were Amplitude, Asana, Box, Canva, Clay, Figma, Hex, monday.com and Slack (from Salesforce).